When an audit or legal hold reaches back more than 6 years, on-demand retrieval from the Compliance API isn't enough for activity metadata or for transcripts of local sessions, meaning sessions on users' machines. Write both to an archive you own at ingestion time. For activity metadata, the limit comes from Activity Feed retention: Anthropic controls it and keeps the records for 6 years.